A greenhouse operator has an agent that reads sensor logs, pulls weather data from an outside tool server, and opens irrigation valves through a function in the farm's own backend. The developer wants one mechanism that decides which of these actions may go ahead.

Permission policies in Claude Managed Agents (beta) are that mechanism. They control which tool calls can run across the agent toolset, MCP toolsets (tools from a connected MCP server), and custom tools.

The valve function is a custom tool, and it needs extra care. The farm's application runs custom tools itself, so the backend should look at each call's outcome before it touches a valve. Under the `auto` policy, for example, a call can be allowed, denied, or paused for approval. Some behavior differs on Amazon Bedrock.